An identifier like `svac_01SDCCSbTxrXDpWc1phhtcfK` can be recognized by its opening characters. In the Claude API it refers to a service account, meaning a non-human identity with a name, such as `ci-deploy-bot`, that belongs to an organization. To fetch that record, the Get Service Account endpoint expects this ID in the URL path and an OAuth access token with the `org:admin` scope rather than an Admin API key. The prefix that marks these IDs is `svac_`.